An automation consultant working for an accounting firm must change one Claude Tag setting on a Slack workspace, drop another so it follows what the workspace inherits, and leave everything else alone. Update Slack Workspace, a beta organization endpoint of the Claude API, changes the settings that a workspace stores:

```
POST /v1/organizations/claude_tag/slack_workspaces/{id}
```

The update is partial. A setting left out of the request is unchanged, and a setting sent as null is cleared, so the workspace inherits it. She therefore sends the new value for the first setting, sends null for the second, and omits the rest. Omitting and sending null are different instructions, so her code must not fill untouched settings with null. If any value is refused, no setting in the request is stored, which means a refused new value also leaves the second setting uncleared.